# Handoff memo: what the agent developer does after the operator enables grants

To: developers of agents on our self-hosted Claude Managed Agents deployment

The operator has finished the server side of workload authorization grants, a beta feature in which the server signs a short-lived JWT that identifies an agent and trades it at an authorization server for an OAuth access token. The remaining work is yours, and you repeat it for each agent that calls the MCP server.

**First, declare the MCP server.** The declaration goes on the agent, not on a session. Include the toolset and the exact URL, and leave the `auth` field out.

**Second, get the agent allowed.** The authorization server must allow the agent's ID for this MCP server and scope. Each subagent that calls the MCP server needs its ID allowed too.

**Third, create a vault and add a `wag` credential:**

```bash
curl -sS --fail-with-body "$ANTHROPIC_BASE_URL/v1/vaults/vlt_011CZkZDLs7fYzm3hXhGLUvx/credentials" \
  -H "x-api-key: $ANTHROPIC_API_KEY" \
  -H "anthropic-version: 2026-10-21" \
  -H "anthropic-beta: managed-agents-2026-04-01,self-hosted-2026-12-01" \
  -H "content-type: application/json" \
  -d '{
    "display_name": "Tickets",
    "auth": {
      "type": "wag",
      "mcp_server_url": "https://mcp.example.com/tickets",
      "scope": "tickets:read"
    }
  }'
```

With single sign-on, send `Authorization: Bearer <token>` in place of the `x-api-key` header. The `scope` value lists scopes separated by spaces. You can omit it, in which case the authorization server's rules decide the access, but a credential used with Keycloak should always set it.

**Fourth, read the response.** A scope or tenant that you sent and that comes back missing or `null` means the credential has to be deleted and added again.